Time awareness is a tradeoff lever on the Claude API with two parts: tell the model that time matters, and show it the elapsed time. It applies when wall-clock time is important to the application. Anthropic's published runs that used it finished sooner and cost less per task, and they gave up a small amount of score. Because quality is being exchanged, it needs validation on the project's eval like any other tradeoff.